Brace expansion in a Glob pattern, as in `**/*.{py,md}`, is denied by the read-confinement hook of the Claude Cookbook's scheduled repository reviewer (Claude Agent SDK, Python). That `PreToolUse` hook keeps reads inside the reviewed repository, and a rejected brace pattern lands in the same `denials` count as a rejected Read path. Every denial costs retries inside the run's turn budget, set by `max_turns`. If reviews of your repository lean on brace patterns, adapt the hook to expand them and run the same checks on each expansion rather than denying the pattern outright.